"How do we know these references point at real text?" asks the editor of an amateur-radio exam tutor. The current design tells Claude in the prompt to name the handbook passage behind each explanation, and the developer has nothing that enforces it.

The Claude API's built-in citations feature is the better fit when references must be trustworthy. With `citations.enabled=true` on the handbook document, the API parses citations into defined response formats and extracts the quoted passage, `cited_text`, directly. For that reason, citations are guaranteed to contain valid pointers to the documents provided. Quality is a second reason to switch: in Anthropic's evaluations, the feature was significantly more likely than purely prompt-based approaches to cite the most relevant quotes. The developer can move the handbook into a `document` block, enable citations and drop the instruction about naming passages.